A pull request can satisfy `seats: 1` in a Claude Approvals policy with nobody having approved it. The seat is filled by whoever opened the pull request, while it's still at its opening commit, or, following a later push, by the person who wrote the latest commit and pushed it too. This needs a pull request opened by a person with write access and a `seats` set that includes that author. On a pull request from a fork or an outside contributor, the author can't fill the single seat alone. The behavior is Claude Approvals counting the author as a required approver.